**Reviewer's Checklist for Study Population Sections 5.2 to 5.4**

This checklist is for reading a draft protocol against the NIH-FDA template for Phase 2 and 3 clinical trials, which Anthropic's anthropics/healthcare repository includes in its clinical-trial-protocol skill. It covers four points drawn from the template's instructions and example text.

- **Is language ability used to exclude anyone?** A draft that lists limited English proficiency among its exclusion criteria (the characteristics that make a person ineligible) conflicts with Section 5.2, which says that this cannot be an exclusion criterion.

- **Is every excluded population justified?** If the draft leaves out a specific group, for example women, minorities, or elderly or pediatric populations, look for "a clear and compelling rationale and justification." That rationale has to establish that including the group is inappropriate given the health of the participants or the purpose of the research. Section 5.2 should also carry a statement regarding equitable selection or the justification for excluding a specific population.

- **Is there a plan for prohibited care?** Where Section 5.3 Lifestyle Considerations applies, it should describe the action to be taken when prohibited medications, treatments or procedures are indicated for a participant's care. The template offers early withdrawal as an example of such an action.

- **Are screen failure data addressed?** Screen failures are consented participants who do not meet one or more required criteria during screening. The example text for Section 5.4, which writers may customize, calls for minimal information on them: demography, screen failure details, eligibility criteria and any serious adverse event (SAE). It ties this requirement to transparent reporting, to the Consolidated Standards of Reporting Trials (CONSORT) publishing requirements and to answering queries from regulatory authorities.